**Q: My process depends on our logo, a policy guide and a pricing table. Can a Claude skill hold actual files, or only text instructions?**

It can hold files. When instructions alone aren't enough, a Claude skill can include reference materials and assets for Claude to consult or use in output:

- Brand assets: font files, logos, color palettes, design templates
- Reference documents: policy guides, workflow procedures, database schemas
- Templates: spreadsheets with formulas, presentation layouts, document styles
- Data files: CSV lookup tables, JSON configurations, pricing databases
- Media files: audio samples, images, video clips

Upload the relevant files while creating the skill. Claude determines whether to embed guidance in SKILL.md, the skill's instruction file, or bundle it as a reference file.